Kwame, a solar installer, asks for a customer meeting to be recorded and then heads to a job site. He wants one short message telling him what was saved and whether anything is left for him to do.

The log-call example of the crm-autopilot skill in Anthropic's small-business plugin ends with such a report. With sample data it reads:

> Logged call activity to Acme Q2 Expansion:
> *"Acme — technical deep dive" (30 min, 10:00am)*
> Created new contact: Ben Rivera (ben.rivera@acme.com) — associated to the deal.
> Call body is a placeholder — add your notes if you want them on the deal timeline.
> [HubSpot: Acme Q2 Expansion]

The five lines give the deal, then the call's title, duration and time, the newly created contact and its association to the deal, the placeholder notice, and a reference to the deal in HubSpot. The placeholder line tells Kwame what remains open.